# Then and now: credentials in `@anthropic-ai/sdk` v0 and v1

Version 1 of Anthropic's TypeScript SDK is the first to use Claude API version `2026-10-21`. Several credential behaviors differ from v0.

| Situation | v0 | v1 |
|---|---|---|
| `new Anthropic({ apiKey, credentials })` | Used the key and ignored `credentials` | Throws a `TypeError` |
| Switching a copy from key to token | Needed `apiKey: null` beside `authToken` | `client.withOptions({ authToken })` is enough |
| `ANTHROPIC_PROFILE` names a missing profile | Skipped it | First request throws an `AnthropicError` |
| Location of the `AnthropicBedrock` key | `client.authToken` | `client.apiKey` |

The first row is one case of a general limit. Two or more of `apiKey`, `authToken`, `credentials`, `config` and `profile` throw a `TypeError`, whether they appear in the constructor or in one `withOptions()` call. Values of `null` and `undefined` are not counted. To authenticate with the credentials object, pass it alone:

```typescript
const client = new Anthropic({ credentials });

// The copy holds the token instead of the credentials object
const tokenClient = client.withOptions({ authToken });
```

The copy works because a credential given to `withOptions` replaces the one held by the client being copied.

For the missing profile, note the timing: the client reports the error on its first request. Calling `loadConfig()` with no argument follows the client's credential order and throws the same `AnthropicError`.

On the AWS and Bedrock platform clients, `null` has an active meaning in v1. Passing `apiKey: null` clears the key, and the client then signs its requests with AWS credentials.